**Decoding National Weather Service JSON into Kotlin types**

JSON from the National Weather Service API reaches the example Kotlin Model Context Protocol (MCP) weather server as typed objects. A temperature is an `Int?`, a wind speed is a `String?`, and each such individual value has `null` as its default. Collections such as the forecast periods start from `emptyList()`. Calling `.body<ForecastResponse>()` on a response performs the decoding. The types are data classes annotated with `@Serializable`: `ForecastResponse`, `ForecastProperties` and `ForecastPeriod` for forecasts, with `PointsResponse`, `AlertsResponse` and `AlertProperties` serving the other requests.

```kotlin
@Serializable
data class ForecastResponse(val properties: ForecastProperties)

@Serializable
data class ForecastProperties(val periods: List<ForecastPeriod> = emptyList())

@Serializable
data class ForecastPeriod(
    val name: String? = null,
    val temperature: Int? = null,
    val temperatureUnit: String? = null,
    val windSpeed: String? = null,
    val windDirection: String? = null,
    val shortForecast: String? = null,
)
```